The manager of a two-doctor dermatology practice wants assurance that a diagnosis code picked from a list of search results can actually be billed before it goes on a claim.

In the `icd10-cm-skill`, which belongs to the Claude for Healthcare plugin in Anthropic's `anthropics/healthcare` GitHub repository, finding a matching result is not the end of the lookup. The skill has Claude search for each diagnosis with `search_codes`, a tool of the plugin's bundled ICD-10 Codes connector, and then confirm the chosen code with one of two other connector tools, `lookup_code` or `validate_code`.

The stated reason is that every code on the claim must be valid and billable. The skill notes elsewhere that bare ICD-10-CM categories such as J45, F32, E11 and N20 are not billable alone and that every code must be carried to its full billable length.